Splitting Claude API usage along two dimensions in one report means writing the same query parameter twice. On the usage endpoint of the legacy Usage and Cost API, `/v1/organizations/usage_report/messages`, a Claude Console organization groups by the data residency dimension and by model together with the first line below. The second line returns daily usage by model alone.

```text
group_by[]=inference_geo&group_by[]=model
group_by[]=model&bucket_width=1d
```

In both cases the grouping parameter is `group_by[]`. The beta Usage and Cost Analytics API is recommended over this legacy API when the integration is new.